**`doctor` passes everything but the MCP tunnel client still isn't connected**

*All checks pass on the tunnel client's `doctor` command, so I assumed our Claude Enterprise MCP tunnel was healthy. It still never connects. How can both be true?*

A clean `doctor` run leaves two problems undetected. The command passes every check when the tunnel is at capacity, and it also passes when the tunnel client's log contains `exceeds limit 100`.

Investigate both. Search the tunnel client's log for `exceeds limit 100`. For capacity, a client refused at the limit waits and repeats `relay authenticated`, and the line `relay reports this tunnel at capacity` shows up only in about the first minute of that wait, so read the log without `--since`.